A lower price on a revised quote can come from a larger quantity, from a material price that turned out to have fallen when re-checked, or from margin given up to win the work. Someone looking back months afterwards has to be able to tell which it was, since the three causes are different facts and just one can be repeated. This reasoning is why the `quote-build` skill in Anthropic's Claude for Manufacturing plugin ranks the "why it changed" column as the most important part of the per-revision change record.